**Weird one: my logging middleware on the Anthropic SDK client printed several entries for what I'm certain was a single `messages.create` call. Did I register it twice or something?**

Probably not. Anthropic SDK middleware, the hook that runs your code around outgoing requests and incoming responses, executes per attempt rather than per API call. When the SDK automatically retries a request, that retry travels through all registered middleware again. One call from your code that needed retries therefore leaves one log entry for each attempt.

Timing middleware behaves the same way: each measurement covers a single attempt. Your calling code still gets one result, which the SDK returns once the final attempt is done.